**Q: Can Zapier for Home Services pull up a customer's invoice, and can it change records or only read them?**

It can both find and change records, using its `job-lookup` component. The Claude marketplace listing for the Zapier for Home Services plugin says `job-lookup` finds five kinds of records through Zapier: customers, jobs, quotes, estimates and invoices. It searches for them in Jobber, Housecall Pro, ServiceTitan or JobNimbus. Beyond finding records, the component adds notes or updates status. The listing says `job-lookup` also covers other tools, among them ServiceM8, Workiz and AccuLynx.